# Design note: a large-toolset agent on Claude Sonnet 5.6

**Context.** Our operations agent runs on the Claude API and calls 60 internal tools. We want all of them to use strict tool use, which holds tool calls to their schemas. Some conversations begin on Claude Opus 5.5 and are handed to a Sonnet model afterward.

**Decision.** Run the agent on Claude Sonnet 5.6 rather than Claude Sonnet 5.5.

**Tool count.** Claude Sonnet 5.5 allows 20 strict tools in a request, which is too few for us. Claude Sonnet 5.6 has higher schema complexity limits and allows 256, so all 60 tools fit in one request.

**Handoffs.** Thinking blocks hold a model's reasoning in the conversation history. Claude Sonnet 5.6 can read those produced by Claude Opus 5.5 and Claude Opus 5, and Claude Sonnet 5.5 can't. Our handoff from Claude Opus 5.5 therefore keeps its reasoning, and so do conversations that started on Claude Sonnet 5.5. If we later start conversations on Claude Opus 5.6, their reasoning won't survive the move to Claude Sonnet 5.6.

**Routing away and back.** Claude Opus 5.6 is the only other model that Claude Sonnet 5.6's blocks carry over to. For every other model the API removes them from the request. Our router will keep sending the complete history anyway, so that Claude Sonnet 5.6 can use its blocks on a return trip.

**Risk.** Long runs pile up tool output, and we use context editing, a beta feature that can clear old tool results. Claude Sonnet 5.5 is warned before a clearing, but Claude Sonnet 5.6 isn't. Before launch, we will confirm in testing that the agent saves needed results early enough.